**Q: `claude_science_featured_connectors_default_changed` came back with `current_value: null`. Did someone shut off all the featured connectors?**

Null doesn't mean off here. This update, found in the `updates` array of a `ClaudeOrganizationSettingsUpdated` activity from the Claude API's `GET /v1/compliance/activities`, covers the organization-wide default for featured connectors in the standalone Claude Science desktop app. A boolean tells you whether featured connectors that weren't set individually are on for members. A null `current_value` says the change removed the organization-wide default, so the plan default now applies.

```json
{
  "type": "claude_science_featured_connectors_default_changed",
  "previous_value": true,
  "current_value": null
}
```

Likewise, a null `previous_value` means no organization-wide default existed before the change and the plan default applied.